**Q: Just joined the team. The committed eval for our Claude app has a runner and results but no `report.html` and no script to make one. How do I see the report?**

It takes two steps, because the report builder ships with the claude-api skill. First, run any `/claude-api` command. That extracts `shared/evals/report/build-report-lite.mjs` along with the skill's guides. Second, run the builder with `node` against the eval's directory:

```bash
R="<base directory>/shared/evals/report"
B="$R/build-report.mjs"; [ -f "$B" ] || B="$R/build-report-lite.mjs"
node "$B" .claude/hillclimb/<flow>/
```

Replace `<base directory>` with the "Base directory for this skill" shown when the skill loaded, and `<flow>` with your eval's folder name. The second line picks the full viewer when it exists and otherwise falls back to the lite builder. Then open `.claude/hillclimb/<flow>/report.html`.